To find out how much the latest finished round of session reviews cost, an administrator of self-hosted Claude Managed Agents opens the **Risk detection** page. Rounds of review are called checks, and the amount displayed there belongs to the last check that completed. An administrator who wants to lower that cost can select fewer agents for risk detection to review.